**Choosing how full the context gets before compaction**

During long refactoring sessions, Yuki keeps an eye on how much of the conversation has piled up, because she wants Claude Code to compact at a point she picks. She would rather state that point as a number of tokens once.

Claude Code calls this threshold the auto-compact window: how full the context gets before compaction. The environment variable `CLAUDE_CODE_AUTO_COMPACT_WINDOW` sets it to a token count, which must be `100000` or more.

```bash
export CLAUDE_CODE_AUTO_COMPACT_WINDOW="200000"
claude
```

The shorter suffixed form, such as `200k`, requires Claude Code v2.1.304 or later. Yuki's second machine runs an earlier version, so she writes the number out in full there. The variable is one of several ways to set the window.